**Board, backlog and search in Canopy compared**

The build plan for Canopy, a JIRA-like project management application in Anthropic's archived riv2025-long-horizon-coding-agent-demo repository, specifies several ways to look at issues. The Kanban board arranges them as cards in columns, while the backlog is where they are ordered by priority and planned into sprints.

| Aspect | Board | Backlog |
|---|---|---|
| Dragging | Moves cards between columns or reorders within one | Reorders by priority or moves issues into sprints |
| Grouping | Swimlanes by assignee, epic or priority | Groups by epic, assignee or priority |
| Filtering | Quick filters for assignee, type and priority | Quick text search and advanced filter |
| Load indicator | Column WIP (work-in-progress) limits with a visual warning | Sprint sections with capacity, plus story point totals |

The two views share the same three grouping fields. The backlog additionally lists bulk selection and actions. The board has a filter that shows either only the sprint or all project issues, and the plan labels multiple boards per project as a future feature.

Search goes beyond these view-level filters. Canopy is specified with a JQL-like query language whose clauses take forms like these:

```
type = Bug
assignee = EMPTY
sprint = ACTIVE
text ~ "search term"
```

Filters can be saved for reuse and shared by exporting them, and a history keeps recent searches. For full-text search the plan names MiniSearch, which looks across each issue's summary, description and comments.